Balanced is the default setup of the pull request review crew in claude-quickstarts, a crew of Claude agents that reviews pull requests. In its authors' tests on 98 pull requests, it did about as well as a single plain Opus session on the 73 known bugs, fixing 52.7 against 50.0, and it cost more, at $1.03 a pull request against $0.70. It pulled ahead on other real faults that weren't on the authors' list, fixing 117.3 against 88.0. Claude models graded those other faults, and the numbers are means over runs.